**Metadata to include before distributing a Claude Code plugin**

Distribution of a Claude Code plugin calls for more metadata than the required `name` alone. Good metadata for that purpose adds `version`, `description`, an `author` object with name and email, `homepage`, `repository`, `license` and `keywords` to the `plugin.json` manifest. That set comes from the plugin-dev manifest reference's recommended example, a plugin named `code-review-assistant` at version `1.0.0` with the `MIT` license.